**Where does the Bundle ID go in the Python SDK when creating a JWT bearer credential? I tried putting it inside `auth`.**

It's the first positional argument of `create`, outside `auth`. The Claude Tag API is in beta for Claude Enterprise organizations only, and the method sits under `client.beta`:

```python
from pathlib import Path
import anthropic

client = anthropic.Anthropic()

credential = client.beta.organization.claude_tag.bundles.credentials.create(
    "capp_011CZkZjLP1cWxj5EtMmdgbq",
    display_name="Customer records",
    allowed_hosts=["crm.example.com"],
    auth={
        "type": "oauth2_jwt_bearer",
        "private_key": Path("private-key.pem").read_text(),
        "token_endpoint": "https://login.example.com/oauth2/token",
        "issuer": "crm-client",
        "audience": "https://login.example.com",
    },
)

print(credential.id)
```

The `auth` dictionary holds only the type and that type's fields, with the PEM key read from disk as text. After the call, `credential.id` contains the new credential's ID.